**An agent called `anthropic.advisor` keeps turning up in my Claude Managed Agents events. None of my agents has that name, so what is it?**

That's the reserved name for advisor consultations. When a session consults its advisor, the activity is reported with the ordinary thread event types, the same ones subagent threads use, under the name `anthropic.advisor`.

The name shows up in two different fields. On the thread lifecycle events it's the `agent_name`. On the event that delivers the advice it's the `from_agent_name`. A filter for advisor traffic therefore has to check both. Expect a `session.thread_status_terminated` event as well, since an advisor thread terminates when its consultation ends. Managed Agents is in beta, and advisor consultation threads are exempt from the limit of 25 child threads per session.